**`SearchResultBlockParam` and `TextBlockParam` together in `client.messages.create`**

In the Anthropic Python SDK, `SearchResultBlockParam` and `TextBlockParam` both come from `anthropic.types`. The first describes a citable `search_result` block. The second appears twice: inside the result's `content` list to hold the passage, and after the results to carry the question. The user message may contain one or more results.

```python
from anthropic.types import TextBlockParam, SearchResultBlockParam

client = Anthropic()

response = client.messages.create(
    model="claude-opus-5-6",
    max_tokens=1024,
    messages=[
        {
            "role": "user",
            "content": [
                SearchResultBlockParam(
                    type="search_result",
                    source="kb://article-1234",
                    title="Return Policy",
                    content=[
                        TextBlockParam(
                            type="text",
                            text="Unused items can be returned within 30 days.",
                        )
                    ],
                    citations={"enabled": True},
                ),
                TextBlockParam(type="text", text="How long do I have to return an item?"),
            ],
        }
    ],
)
```

Citations are disabled by default, so `citations={"enabled": True}` is what turns them on.